A data engineer, Mei, is building a timeline of each meeting from note-taker start to notes sent. Matching events by timestamp fails whenever two meetings finish in the same minute.

The Claude API's compliance activity feed, `GET /v1/compliance/activities`, supplies identifiers for the join. A `meeting_notes_distributed` activity, which records the distribution of the Claude Meetings assistant's notes after a meeting, carries two tagged IDs (identifiers that begin with a prefix such as `mtas_`):

- `meeting_assistant_id` identifies the run of the assistant whose notes these are, for example "mtas_01HX...".
- `claude_project_id` identifies the Claude project the notes are written to, for example "claude_proj_01HX...". It is the same project that the meeting's other records name.

Mei can link the distribution to the `meeting_assistant_started` record by `meeting_assistant_id`, and group distributions by `claude_project_id` to see which project holds each set of notes.